A training conversation that opens with an assistant turn, closes on a user turn, contains only one message, or puts two user turns in a row breaks the dataset format for finetuning Claude on Amazon Bedrock. A valid conversation has two or more entries, begins with role "user", switches between user and assistant at every step, and finishes with role "assistant". These requirements apply to the `messages` list in every example, as given in the Claude Cookbook's August 2024 tutorial on finetuning Claude 3 Haiku.